**I read that Anthropic doesn't train on Claude Team data, so I told our board Anthropic never processes it for its own purposes. Was I right?**

That overstates it. By default, Anthropic does not use conversations, files or connected data from Claude Team or Enterprise accounts to train its models, but training is a separate question from processing. Anthropic may process your organization's data for internal processes such as safety-related review, product support or incident response. The details are in Anthropic's Data Processing Addendum, which is the document to give your board or legal counsel. A more accurate statement for the board covers both points: no training by default, and possible processing by Anthropic for internal purposes like those three.